**We only ever touch our old systems when something breaks or an auditor sets a date. Is that what Anthropic's code modernization playbook means by "Ad hoc"?**

It matches closely. Ad hoc is the lowest of the four levels in the example maturity model in Anthropic's code modernization playbook, and it describes organizations that deal with legacy systems only when something forces them to. The playbook names three such triggers: failures, programmers who are retiring, and regulatory deadlines. When one of them arrives, teams at the Ad hoc level scramble to decode code that was never documented and to patch 30-year-old systems.